Moving from `AnthropicFullAccess` to a policy you wrote yourself means listing permissions that were previously included. For Enterprise Frontier Safeguards setup on Claude Platform on AWS, where the feature is in beta, two of those permissions come from AWS STS rather than from `aws-external-anthropic`. Your policy must grant each of them to the IAM principal doing the setup: `sts:TagGetWebIdentityToken` and `sts:GetWebIdentityToken`.